A Claude Enterprise organization with 2,500 members cannot be listed in one Admin API request, since `limit` stops at 1,000 (and is 20 if omitted). The rest arrives over further requests, each passing at most one of `before_id` or `after_id`, built from the `first_id` and `last_id` of the previous response, until `has_more` turns `false`. Invite lists follow the same scheme, called ID-based pagination.